**On-demand compaction and kept thinking (Claude API)**

On-demand compaction has the Claude API write the summary of a conversation's older turns and return it as a compaction block. On models with preserved thinking, such as Claude Opus 5.6 and Claude Sonnet 5.6, it is the way to shorten a history while recent turns keep their thinking blocks. That result depends on meeting compaction's conditions for kept thinking. Once the block comes back, place it at the start of `messages` and take out the messages it summarizes.